Lucía is a bootcamp graduate preparing her first tool for Claude on Amazon Bedrock. She has sample values for her function's arguments in a Python dictionary and is about to paste them straight into a website that generates schemas. A mentor points at one value and tells her the text is still Python.

Generating a tool's JSON schema, which tells Claude what arguments the function expects, starts from sample data in proper JSON format. The main difference when converting a Python dictionary is changing Python's `True` to JSON's lowercase `true`. Her Python sample is:

```python
{"ids": [1], "profile": {"active": True}, "primary_id": "abc", "value": 20}
```

The JSON version keeps the same values, apart from the lowercase `true`:

```json
{"ids": [1], "profile": {"active": true}, "primary_id": "abc", "value": 20}
```

Lucía pastes the JSON version into an online "JSON to JSON Schema converter".